Couples using a wedding-planning chat see the Send button greyed out whenever the assistant is checking venue availability. The developer added that lock on purpose, parking typed text until every pending lookup had returned. A bride who wants to change the guest count has to wait.

The lock is unnecessary when the Claude Managed Agents session has async tools, which let the agent keep working and answer messages while calls run. They are set at creation and no session update can turn them on later (Python SDK):

```python
session = client.beta.sessions.create(
    agent=AGENT_ID,
    environment_id=ENVIRONMENT_ID,
    async_tools={"type": "enabled"},
)
```

In such a session the client sends each user message right away with `events.send`, even while calls are open. The user's input is read outside the loop that consumes the event stream, so that typing never stalls it. Async tools can add runtime and token cost.